An operations manager at a design agency is listing every outside Zoom service that Claude could reach once her staff install a new add-on for Zoom work. She wants the complete list, with names.

The Zoom Plugin for Claude, found in Anthropic's knowledge-work-plugins repository under `partner-built/zoom-plugin`, bundles exactly three connectors. Each is an MCP server, a Zoom-hosted service that gives Claude live tools, and all three are defined in the plugin's `.mcp.json` file:

- `zoom-mcp` covers meetings, recordings, summaries, and meeting assets.
- `zoom-docs-mcp` covers Zoom Docs creation, retrieval, and Markdown-based document workflows.
- `zoom-whiteboard-mcp` covers Whiteboard-specific workflows.

Each connector has its own endpoint and reads a bearer token from its own environment variable. The plugin's instructions are to export tokens for the Zoom surfaces that Claude should use.